**Windsor.ai for Paid Media: An Overview**

Windsor.ai for Paid Media is a plugin in the Claude marketplace on claude.com. It brings six advertising platforms into a single chat: Google Ads, Meta Ads (Facebook and Instagram), TikTok Ads, LinkedIn Ads, Microsoft Ads (Bing) and Amazon Ads. From that chat, a user can create, manage and report on campaigns across PPC (pay-per-click) and paid social advertising.

The marketplace listing names five things that people use the plugin for. Two involve starting something new. Advertisers build Google Ads Search campaigns with it, from keywords through to ads and sitelinks, and they launch Meta Ads campaigns aimed at sales, leads, traffic or messages.

The other three uses concern advertising that already exists. The first is finding search terms that waste spend and adding them as negative keywords, which are terms an advertiser wants to exclude. The second is diagnosis: seeing why a campaign is limited by budget, or why an ad is not running. The third is spotting tired creatives from frequency.

Because the plugin can alter ad accounts as well as report on them, the listing attaches two conditions to its changes. Claude asks the user to confirm each change, and new campaigns, ad sets and ads start paused or as drafts. A Meta Ads campaign launched for leads, for example, begins in a paused or draft state rather than running at the moment it is created.